Imagine a Slack workspace with a guest policy (the rule for what Claude does while a Slack guest is present) that one of its channels simply inherits. Updating some other setting on that channel yields a response without the workspace's policy in it. The reason is that the response describes the channel with only its stored settings and omits inherited ones. That is how channel updates respond in the Claude Tag API, a beta for Claude Enterprise organizations only.